**Changing a region's key or bucket for a Google Cloud project**

To point one region at a different encryption key or storage bucket, or to turn a data control on or off, an organization using Claude on Google Cloud's Agent Platform sends only the parts it wants changed. Controls and regions omitted from the request stay as they are. The project is identified by its `project_number` in the path:

```
POST /v1/organizations/providers/google/projects/{project_number}/data_controls
```

The Claude API beta reference calls this operation Update Google-Managed Project Data Controls.